**Seeing exactly what the assistant searched for**

Sommeliers testing a wine-pairing assistant complain that some suggestions miss the mark, and the developer wants to see which search terms went to the remote cellar server. The current workaround asks Claude to describe its own lookups in prose.

No self-report is needed with the Claude API's MCP connector (beta), which lets the Messages API call tools on remote Model Context Protocol (MCP) servers. Each call that Claude makes shows up in the response content as an `mcp_tool_use` block:

```json
{
  "type": "mcp_tool_use",
  "id": "mcptoolu_014Q35RayjACSWkSj4X2yov1",
  "name": "echo",
  "server_name": "example-mcp",
  "input": { "param1": "value1", "param2": "value2" }
}
```

`name` is the tool, `server_name` is the server it lives on, and `input` holds the arguments, which are the search terms the developer is after. The field here is `server_name`, not the `mcp_server_name` used in toolsets. The `id` reappears as `tool_use_id` on the matching `mcp_tool_result` block.